**Q: What does `it cannot be resumed or re-entered` mean for a Claude Code worktree? Is my work gone?**

Your work is still on disk. The message means that nothing in the current session vouches for the worktree from the place where you launched Claude Code.

You have up to two ways forward. One is to recreate the worktree. The old directory and its work remain on disk for manual recovery, so pull out any changes you need before recreating. The other applies when the worktree has a parent checkout, the main working directory it shares repository history with: resuming the session from there also works. If the worktree has no parent checkout, recreating it is the fix.